**Upgrade planning: Claude Code versions for Claude apps gateway policy features**

A Claude apps gateway runs Claude Code on a server and delivers managed policies to Claude Code clients. Some features depend on the server's version, some on the clients', and some on both.

| Version | Where | What depends on it |
| - | - | - |
| v2.1.242 | Server and clients | `promptCacheTtl: 1h` and `subagentPromptCacheTtl: 1h` |
| v2.1.259 | Server and clients | `managedMcpServers` |
| v2.1.286 | Server | Spend limits counting one-hour cache writes at their higher rate |
| v2.1.287 | Clients | Before it, terminal sessions treated Opus and Fable models as 200K unless the ID ended in `[1m]` |
| v2.1.334 | Clients | Before it, terminal sessions with the 1M window compacted at about 967K tokens |

The two cache keys replace the default five-minute prompt cache TTL with one hour: the first for the main conversation, the optional second for subagents, workflows, and background requests. They go in a policy's existing `code`, `cli`, or `settings` block, followed by a gateway restart. Version alone isn't sufficient. Upstreams must offer the one-hour TTL for every model served, because a rejected TTL fails the request with no five-minute retry from the gateway or from Claude Code.

A server between v2.1.242 and v2.1.286 accepts the cache keys, but its spend limits don't count the higher rate. One-hour writes cost more than five-minute writes.

`managedMcpServers` goes in a policy's `cli` block and provides MCP servers to the clients that the policy matches. The gateway applies Claude Code's client-side rules to each entry at boot and refuses to start, naming the entry, if one fails.